`cma-server`, the server in self-hosted Claude Managed Agents, sends the conversation so far to your inference provider on every model call. Tool inputs and tool results are part of what it sends. The provider is the Claude API unless you configure another one, such as Amazon Bedrock, Microsoft Foundry, or your own model gateway. Hosting the service yourself puts the storage for agents, sessions, and session history on your infrastructure, while the conversation content still travels to wherever the model runs.